**Decision guide: fix the system or fix the question?**

A scientist using the Parameter Fixation Strategy reference, from the scientific-problem-selection skill in Anthropic's bio-research plugin, has to pick a project parameter to hold fixed while others float (stay changeable). Two of its four common choices are the system, meaning the organism, tissue or cell type, and the question, meaning the biological phenomenon.

**Fix the system if** you are an expert in the organism, tissue or cell type. According to the reference, this lets you ask multiple questions and try various tools. Its example is a researcher who studies *Drosophila* neural development and lets the specific questions and methods emerge.

**Fix the question if** you care deeply about a biological phenomenon. The reference says this enables testing across systems, with the best tool for each. Its example is a researcher who wants to understand phase separation and will study it wherever it is clearest.

Two of the reference's strategic questions for identifying the right fixed parameter supply prompts to work through before deciding.

*What can you prototype quickly?*
- Which test article could you build rapidly?
- Which experimental conditions enable an early go/no-go decision?
- What gives you the fastest feedback?

*What are people around you unusually good at?*
- What expertise does the lab have?
- What are the core facility's capabilities?
- Where are your collaborators strong?
- What is your own unique combination of skills?

The tool floats under both choices. They differ in whether the question or the system floats alongside it.